**Light request traffic is not a full clearance**

"We only start 40 searches a minute, so limits aren't a concern," wrote the developer of a genealogy app whose AI agent digs through census records for each customer. The design review accepted the sentence because the figure looked small.

That figure addresses only one layer. The app uses Claude Managed Agents, a beta feature whose endpoints are limited for each organization to 300 requests per minute for creates (agents, sessions, environments) and 1,200 per minute for reads (retrieve, list, stream). Forty session creations per minute fits easily under 300.

Staying below both numbers, however, gives no exemption from the organization-level spend limits or the usage-tier rate limits, which also apply to the organization. The review should list four items to check: create requests, read requests, the spend limit, and the rate limits of the organization's usage tier.